A veteran coder at a primary care group has watched colleagues submit codes from habit after the code set had changed. Before trusting an AI assistant, he asks whether it would make the same mistake by drawing on old knowledge.

The ICD-10-CM Coding Skill, in the Claude for Healthcare plugin, guards against this with verified lookup. Every code is confirmed against a current ICD-10-CM source rather than recalled from memory. As a result, post-2022 code-set changes, F32.A being one example, are handled correctly.

The confirmation runs through the ICD-10 Codes connector that comes bundled with the plugin, and it applies to each code the skill produces, familiar ones included. The check does not remove his role: the skill assists coding workflows and does not replace certified coder review, and final claim responsibility remains with the billing provider.